**Adding a second cluster to a working tunnel**

Bringing up a second cluster for a Claude Enterprise MCP tunnel saves the Owner some work, because servers with existing connectors need no new ones. The engineer still has to see traffic there. Have a member ask Claude for the tool call again and again until `request completed` with status `200` or `202` turns up in the new install's `mcp-proxy` log. Unless the procedure being followed names one install to test, a fresh line must appear on every cluster or host.